**A sick node and a pod that won't go**

A farm-management service runs irrigation-planning agents on self-hosted Claude Managed Agents on Kubernetes. The operator killed the processes in a compromised sandbox pod, but it still shows `Terminating`, and its node isn't `Ready`.

In that state the pod's code can still run, and with a node that isn't `Ready` there is no time limit. Powering off the node's machine stops it, but other sessions pay for that. The node's other pods end too, and their commands can run again. All the node's sessions wait until it's repaired or deleted.

If waiting isn't acceptable, keep to this order: power off the machine, and delete the node only after that. Finish by revoking and replacing each credential that the sandbox could read.